Five Claude Code keybinding contexts besides `Chat` define default chords (keystroke sequences) on the `ctrl+x` prefix:

* `Task`, a task running in the foreground: `ctrl+x ctrl+b`
* `PermissionPrompt`: `ctrl+x r` (v2.1.335 or later), `ctrl+x ctrl+r` (v2.1.337 or later), and `ctrl+x y` and `ctrl+x o` (v2.1.345 or later)
* `DiffPanel`, while the diff panel is open: `ctrl+x b` (v2.1.260 or later)
* `Pane`, a focused pane drawn by a mod: `ctrl+x left`, `ctrl+x right`, `ctrl+x up`, `ctrl+x down` and `ctrl+x x`
* `PaneField`, a focused input field or select in such a pane: `ctrl+x x`